A systems administrator learns that the company's financial controls review will include the accounting servers he runs. He wants to know in advance which of his routines will be examined.

The relevant list is the ITGC template in the `sox-testing` skill, from the finance plugin in Anthropic's knowledge-work-plugins repository. ITGC stands for IT general controls, covering access, change management and operations. The skill tells Claude to provide five test steps for this area:

1. Test user access provisioning and de-provisioning.
2. Verify privileged access reviews.
3. Test change management approval and testing.
4. Verify batch job monitoring and exception handling.
5. Test backup and recovery procedures.

The template goes with the `itgc` control area, given with a testing period:

```
/sox itgc 2024-Q4
```

These SOX workpapers are not audit or legal advice and should be reviewed by qualified financial professionals before use in audit documentation.